# Merchant side and shopping side in a commerce-agents marketplace

Anthropic's anthropics/commerce-agents repository provides reference packages for a merchant agent, which works with an operator inside their back office, and for a shopping agent. The commerce-merchant-operations skill of the commerce-builder plugin describes how the two sides treat identity when many sellers share a marketplace.

| Question | Merchant side | Shopping side |
|---|---|---|
| Who is the memory subject? | The operator's own business | The shopper |
| What keys the facts? | The business's `merchant_id` | The shopper |

For the merchant agent, the key is supplied by `memory_subject` in `merchant_agent/executor.py`, a file under `merchant-agent/core/`. A business's remembered facts sit under its `merchant_id`, while facts about a shopper sit under that shopper.

A shopping deployment handles seller identity through search. The seller is a search dimension, held in `SearchFilters.attributes`, and the components display it. Policies get similar care: where a seller's terms are not the same as the platform's, `search_policies` results say whose terms are being reported.

Seller identity plays no part in fencing, the wrapping of tool results before they reach the model (the merchant agent's fence is `MERCHANT_FENCE` in `merchant_agent/fencing.py`). The skill's rule is that content from many sellers goes through the one fence. Sellers get no labels of their own within it, and there is no seller whose text is allowed to bypass it.